# The Requesters List for a Directory Connector in the Claude API

Among the beta organization endpoints of the Claude API is one named List Connector Request Requesters. It answers a narrow question: which members asked for a particular directory connector? A requester, in this sense, is a member who asked for the connector. The call is a GET request, and its path names the connector through the `directory_connector_id` placeholder:

```
GET /v1/organizations/connector_requests/{directory_connector_id}/requesters
```

Each call covers one directory connector. The list is ordered newest first, so the most recent request comes at the top and older requests follow it.

The unit of the list is the request. There is one entry per request, and the object that describes such an entry is `BetaConnectorRequestRequester`. That object stands for one member's request for the connector, and it is listed under its Connector Request.

Two properties of the object matter when reading the list. First, a member who asked again after a decision appears once per request. Such a member therefore has more than one entry, and the number of entries can be higher than the number of different members who asked. Second, `BetaConnectorRequestRequester` has no ID. The identifier in the path, `directory_connector_id`, belongs to the directory connector, and the individual requester object carries no ID of its own.